**Q: For small chores like help desk tickets, it's best to have people learn a dedicated tool for each one, correct?**

Anthropic's article on how Slack builds human-agent teams advises otherwise. It recommends routing routine, transactional tasks to a general agent rather than asking people to remember a specialized tool. You train an agent to handle the repetitive job, and the article's examples are filing a help desk ticket and pulling last week's metrics into a status update. The same guidance on delegating roles offers a test for agents you already have. Their value should be felt, not mandated, and if people can't articulate what an agent is for, it may be time to retire it.